**Retrying several MCP servers at once in Claude Code**

When several Model Context Protocol (MCP) servers in a Claude Code session have failed to connect, or are waiting on authentication, they can all be retried together. Version 2.1.284, released on September 28, 2026, introduced a command for the interactive terminal that covered both groups of servers in one go:

```
/mcp reconnect all
```